**Q: I thought switching off user plugin marketplaces in Claude Desktop only touched marketplace plugins. Why did a plugin sitting in someone's skills folder stop working?**

The reach of that setting grew in Claude Desktop v6.28899.2 (2026-11-19), and the release marked the change as breaking. From that version, when the managed key `userPluginMarketplacesEnabled` was off, it usually also stopped plugins kept in skills folders, together with their hooks and servers. It usually stopped `/plugin-authoring` too.

Plain skills still load with the key off. If the item in the skills folder is a plugin, expect it to be stopped in most cases, though "usually" means this is not guaranteed for every plugin.